**Reusing an existing runner's output: which keys need renaming?**

An eval runner that already emits `case_id` or `id` can keep doing so in a `/claude-api hillclimb` loop, where a Claude-powered app is rescored each round. The report adapter treats either spelling in `results.jsonl` as `prompt_id`. Timing, tool and token fields get no such aliasing. A runner that names them differently has to switch to the exact keys: `latency_s`, `tool_calls`, `web_searches` and `usage`, the last shaped as `{"input_tokens": ..., "output_tokens": ...}`.